The social studies teacher plan (`id: teacher_plan`) produced by Anthropic's `k12-lesson-differentiation` skill has a maximum of 3 pages, which in practice means about 1,200 words rendered. When a draft runs long, Claude is to tighten the tier sections and overview before touching the closers: Flexible Grouping, Why this works and Next Steps. "Why this works (1)" and "Why this works (2)" are required, and the length budget is not grounds for dropping them.